**Okay, so I signed out of my Claude account everywhere, and now my laptop and my phone are both logged out. How do I get back in? Does signing back in need anything special?**

You authenticate again, and there are two ways to do it: Google login, or a login link sent to your email address. After you log out of all active Claude sessions, that step is required to regain access on any device, because the action signs out everything where you were previously logged in: web browsers, mobile devices, desktop applications, Claude Code, and tools such as Claude in Chrome and Claude in Slack.